Listing `example.com` produces different results depending on which allowlist of a self-hosted Claude Managed Agents server holds it. For web reading, that one entry also opens `docs.example.com`, because `web_tools.allowed_domains` covers the subdomains of each entry. For repositories, the same entry does not admit `git.example.com`, and a wildcard can't close the gap. The Git host has to appear by its exact hostname in `git.allowed_hostnames`, where matching is exact and subdomains are not covered.